Multiple identity providers and split domains are two controls that Claude centralized management (beta on Enterprise plans) adds for a parent organization. Multiple identity providers connects more than one SSO and SCIM configuration under one parent, with each domain routed to one or more of them, and it is managed on the Identity providers page. Split domains routes one domain to more than one identity provider for sign-in and lets admins choose who sees each provider at sign-in. It is managed on Domains and Identity providers.